HTTP and WebSocket are two of the MCP (Model Context Protocol) server types that Claude Code plugins support. The plugin-dev toolkit's server types reference recommends HTTP for integrating with REST APIs, stateless interactions, token-based auth and a simple request/response pattern. It recommends WebSocket for real-time updates, collaborative features, cases where low latency is critical, and cases where bi-directional streaming is required.